**Bug report: the help widget shows objects where the answer should be**

*Component:* a Python backend that calls `claude-opus-5-6` through the Anthropic Python SDK.

*Symptom:* the handler returns `str(response.content)`, and users see a printed list in place of a reply.

*Cause:* the author assumed that `client.messages.create` puts a string in `content`. It puts a list there, and every item is a content block object. `TextBlock`, `ThinkingBlock` and `ToolUseBlock` are among the kinds that can turn up.

*Rejected patch:* `response.content[0].text`. It reads `.text` without first looking at `.type`, and so it takes for granted that the first block is a text block.

*Accepted patch:* walk through the list and read only the blocks whose type is `"text"`.

```python
import anthropic

client = anthropic.Anthropic()

response = client.messages.create(
    model="claude-opus-5-6",
    max_tokens=16000,
    system="You are a helpful coding assistant. Always provide examples in Python.",
    messages=[{"role": "user", "content": "How do I read a JSON file?"}]
)
for block in response.content:
    if block.type == "text":
        print(block.text)
```

*Notes from triage:* the request half of the handler was correct all along. A basic call supplies `model`, `max_tokens` and `messages`, the last being a list of dictionaries with a `role` and a `content`. One commenter suspected the string passed as `system`, but a plain string is a valid form of that argument. The other form is a list of `{"type": "text", "text": ...}` blocks, which can carry `cache_control` for prompt caching. The widget does not mark its prompt that way, so the string stayed.